`user.define_outcome` takes the place of `user.message` as the opening event of a Claude Managed Agents session whenever the job comes down to one checkable deliverable, such as an artifact, a report or a PR. For that kind of job it is the default choice, since the harness (the Managed Agents machinery that runs the agent) then grades each iteration against your rubric. The two events are mutually exclusive as a kickoff: send `user.define_outcome` or send `user.message`, and never send both.